A grant-writing assistant asks Claude for a Word report. The call returns, and the developer is left wondering where the actual `.docx` is and how to get it onto his server.

When an Agent Skill (here the pre-built Word Skill, `docx`) makes a document, the work happens in the code execution container, and the document is saved there as a file. The Messages API response includes a reference to that file, containing a file ID.

Retrieval takes two steps. First, extract the file ID from the response. With current code execution tool versions it sits in the `bash_code_execution_tool_result` block. Second, download the file with the Files API. In the Python SDK, with the extracted ID in `file_id`:

```python
file_content = client.files.download(file_id=file_id)
file_content.write_to_file("report.docx")
```